**Troubleshooting: Usage and Cost Analytics totals don't match the Claude project's code**

*Symptom.* A read of `GET /v1/organizations/analytics/usage` or `GET /v1/organizations/analytics/cost` shows models that the project never calls, or a volume far from what its code could produce.

**The total is too high.** These reports span the whole organization, Claude Code and Console activity included. A key used by several projects also merges their traffic, so no read can be pinned to one of them. Reconcile against an estimate from the code, then narrow both endpoints:

- `products[]` accepts `messages_api`, `message_batches_api` and `managed_agents_api`.
- `api_key_ids[]` or `workspace_ids[]` isolates a project that has its own key or workspace.

Where no such separation exists, creating per-project keys or workspaces is a prerequisite for measuring the project. The goal is the project's own spend, since that figure directs the optimization effort.

**The total dropped sharply after filtering.** A `products[]` filter retains only rows attributed to the named products. Rows that carry no product disappear, and so does traffic attributed to some other product. Run the same query unfiltered and compare the two totals.

**The total is too low on Claude Platform on AWS.** One request sees one region's workspaces. Repeat it for each region in the code and sum the answers.

**The traffic is missing altogether.** Check whether the code targets Amazon Bedrock, Vertex AI or Microsoft Foundry. The Usage and Cost Analytics page lists none of them, so the reports may not contain that traffic. Ask whether it shows up in an organization whose reports are accessible. Failing that, use the application's logged `usage` objects or the platform's billing view.